**Build order for a co-browsing support tool**

A developer adding Zoom Cobrowse to a support workflow starts by reading the Get Started Guide and then stands up an auth server with JWT authentication. The customer page is integrated before the agent portal is deployed. Privacy masking, which hides sensitive customer data from agents, is tested last. This five-step sequence is the "Next Steps" list in the customer support co-browsing guide of the partner-built Zoom plugin.